Diagnosing why a group of AI agents failed to coordinate takes more than a record of what each one did. Agents decide dynamically and are non-deterministic from run to run, so traces also need to show their decision patterns and interaction structures. Once emergent behaviors arise from complex interactions, a team that cannot see how agents communicate, delegate and synthesize results will find debugging nearly impossible. For these reasons, Anthropic's guide "Building Effective AI Agents" treats observability as even more critical in multi-agent systems.